**How Claude Code treats model names: versions 2.1.311 and 2.1.312**

Claude Code, Anthropic's agentic coding tool, adjusts some of its behavior according to the model in use and the provider that serves it. Two consecutive releases changed several of these rules.

On Bedrock, Vertex, Foundry and Mantle, a model can appear under a name that Claude Code doesn't recognize, such as a custom deployment name or an inference profile ARN. Version 2.1.312 changed those four providers to use the shorter system prompt for such names. The rule holds even when the name fronts Sonnet or Haiku. Setting `CLAUDE_CODE_SIMPLE_SYSTEM_PROMPT=0` keeps the full prompt.

The same four providers had gained a new origin for model settings one release earlier. Version 2.1.311 changed Claude Code on Bedrock, Mantle, Vertex and Foundry to load model settings from a signed file on downloads.claude.ai, and `CLAUDE_CODE_MODEL_CATALOG=off` turns that loading off.

Displayed names became shorter in 2.1.311 as well. Model names and IDs dropped the `[1m]` suffix and its label on models where the suffix has no effect. The suffix is still accepted on those models.

One change applies to a named set of models on Anthropic's API. As of 2.1.311, the keyword `ultrathink` in the interactive terminal runs its turn at xhigh effort on Opus 5.5, Sonnet 5.5, Haiku 5.5 and Fable 5.1. When it is typed while Claude is working, it raises the effort for the rest of that turn. The rainbow shown for the keyword appears only where it can raise effort, and it does not appear when the word is quoted or is part of a file path.